**I run onboarding, not engineering. Is there something we should ask new customers before we mark their Claude setup as done?**

Ask how their organization pays for its Claude API usage. Linked billing, part of the Claude Platform OAuth beta, lets your app charge requests to the customer's Claude organization, and that organization is eligible only if it pays Anthropic directly.

Finishing the link step doesn't settle the question. Some organizations billed through a cloud marketplace can link successfully, and then every request that you bill to them is refused with 403 `user_profile_not_billable`. Your engineers can't check this for you, because the status of the customer's organization isn't visible from your side. Having such a customer link the same organization a second time won't clear the error either.